Short clips about skate culture, street food and festivals are what Amara's clients post, and they complain that the scripts from her Claude-based generator sound like encyclopedia entries. She wants punchier copy for those topics without changing how tutorials are written.

A routing workflow allows that separation: each topic is categorized first, and each category has its own prompt. Amara can give the Entertainment category a prompt such as this example:

```
Write a high-energy, culturally-relevant script about [TOPIC] using trendy language and engaging hooks that balance entertainment value with insider insights.
```

The placeholder `[TOPIC]` is replaced with the user's subject, such as "surfing", before the prompt is sent to Claude. Only topics categorized as Entertainment receive this wording. Tutorial subjects go to the Educational category, whose prompt asks for digestible insights and relatable examples instead.